To get an Anthropic API key into a Python program without writing it in the code, the line `ANTHROPIC_API_KEY=your_key_here` can go into a `.env` file, which the program loads before building its Claude API client.

```python
from dotenv import load_dotenv
load_dotenv()

import anthropic
client = anthropic.Anthropic()
```

Here `load_dotenv()` loads the environment variables and `anthropic.Anthropic()` creates the Anthropic Python SDK client. This is the setup followed by the Claude Cookbook's Programmatic Tool Calling (PTC) tutorial, published November 24, 2025.